Zoom Scribe fast mode, the synchronous mode of Zoom's file transcription product, has two current API limits according to the Scribe troubleshooting guide in the partner-built Zoom plugin (anthropics/knowledge-work-plugins). The maximum file size is `100 MB` and the maximum duration is `2 hours`. The guide gives these figures in its entry on fast mode returning `413 Request Entity Too Large`.